**Q: How many tools does the Fastmail plugin for Claude have, and is it only email?**

The Fastmail MCP server listed in the Claude marketplace provides 24 tools, and email is just one of the areas they cover. An MCP server exposes external data and tools to AI clients through an open standard. Fastmail's tools also handle calendars, contacts and notes, among other things. One example from each area: `read_email` for mail, `create_event` for calendars, `search_contacts` for contacts and `add_to_note` for notes. Two further tools in the list of 24 are `list_identities` and `set_memo`.